**We moved to `ant apply`. Are the direct create and update commands for agents still usable, and what's the catch?**

They still work for one-off provisioning of a Managed Agents agent (beta). Create it with `ant beta:agents create <<'YAML'`, supplying the request body as YAML on stdin, and change it later with `ant beta:agents update --agent-id ... --version N`.

The catch is bookkeeping: you keep track of the IDs yourself. With `ant apply`, the `ant` CLI syncs resource files from your repo and records their IDs in `claude-lock.json`. An agent made with `ant beta:agents create` also cannot be adopted by `ant apply` afterward, since applying a file that describes it creates a second agent.